Two copies are involved when someone attaches, say, a spreadsheet to a message in a project in claude.ai's new projects experience: the file the user uploaded, and the copy that the project holds. Removing the project's copy, or the entire project, can leave the uploaded file in place. Claude Enterprise organizations should expect this result from the Compliance API's Delete project and Delete file endpoints.